**Does the "retiring" key variable get the same value for a redeploy and a restore?**

*I assumed so, but my self-hosted Claude Managed Agents server is logging `sealed under a different encryption key` and I want to check.*

No, `CMA_STORE__CREDENTIALS_ENCRYPTION_KEYS_RETIRING` differs between the two cases:

- **Redeploying the old release:** copy the value that the new release uses, if it has one.
- **Restoring a backup:** use the encryption key that your server had at the time you took that backup.

The other variable doesn't depend on the case. `CMA_STORE__CREDENTIALS_ENCRYPTION_KEY` gets your newest encryption key either way. Set both in the `cma-server-keys` Secret on Kubernetes, or in the old `.env` on Docker Compose, and start the old server again.